Financial risk is rated MEDIUM-HIGH and owned by the CFO, operational risk is MEDIUM and owned by the VPE, and market risk is MEDIUM and owned by the CEO/VPE in a dashboard that also names priority actions for each category. The dashboard follows individual risks grouped under the same three categories, each stated with its impact level, probability and mitigation. These invented assessments concern the fictional TechStart Inc's plan to hire 3 senior engineers, and they come from the sample `hiring_decision.md` report of the chief of staff agent example in anthropics/claude-cookbooks.